The maintainer of a busy open-source library is curious what a port to a new language would involve, but he is wary of letting an AI agent loose in the repository. Will an assessment leave his code untouched?

The feasibility prompt in Anthropic's Claude Code Migration Kit, `prompts/00-feasibility.md`, is read-only toward the repository under survey. It allows read-only commands such as grep, git log and line counts. It forbids edits to the codebase and forbids test runs. Exactly one build may be run, plus the typecheck if that is a separate command, and the reason is measurement: timing the current build gives the baseline for the report.

The prompt permits a single write, which is appending to `migration/cost-log.tsv`. What it asks Claude for is "a report, not code."